Two days before launch, the developer of a garden-planning app is writing a go-live checklist for its move to Claude Opus 5.6. The checklist covers the model ID, prices, and prompts, but nothing about account-level settings that could block requests.

One item is missing: data retention. Claude Opus 5.6 requires 30-day data retention, unless the organization is eligible to use the model with zero data retention. On the Claude API, a request that doesn't meet this requirement comes back with a 400 error, so a well-formed call to `claude-opus-5-6` can still fail.

The developer should find out which retention arrangement the organization has. If it uses zero data retention, or reaches Claude through a cloud platform, the model-specific data retention requirements need to be checked before Claude Opus 5.6 is used.